Spoken conversations with Claude need a second safeguard beyond the organization's AI security server, because a small share of their tool calls never goes to it, even though prompts and the other tool calls do. When the server does reject a spoken request, the usual result is that the call stops with a general error message, and the user isn't told the server's reason. This is how Inference hooks, a Claude Enterprise feature, behave in voice mode.